**`fallbacks` requests a retry but doesn't promise one**

The `fallbacks` field turns on server-side fallback (Claude API, beta), which retries a refused request on another model. Several conditions still leave the refusal in place with no later entry run: the refusal's category is excluded, default routing has no model for that category, a tool-use block is open in a stream, or a compaction summary was declined. Message threads add one more possibility, since the API might skip a fallback model on a thread. Code that sets `fallbacks` should keep handling `stop_reason` `refusal`.